**One of my agents has nothing set for its inference region. Which region do its requests end up using?**

They use the workspace's default. In the `anthropic_beta_agents` data source of the Anthropic Terraform provider (public beta), `items.model.inference_geo` is a read-only String giving the geographic region for model inference. When it is unset on a Claude Managed Agents agent, requests fall through to the workspace's `default_inference_geo`. To see what each agent has configured, read the attribute from `items`:

```hcl
data "anthropic_beta_agents" "all" {}

output "inference_geos" {
  value = { for a in data.anthropic_beta_agents.all.items : a.id => a.model.inference_geo }
}
```